**Matching tunnel setup to the rule's workspace scope**

Look at the scope of the federation rule before provisioning an MCP tunnel on Claude Platform (research preview) with programmatic access. If the rule belongs to the organization's default workspace, nothing extra is required, since the setup component uses that workspace unless told otherwise. If the rule is scoped elsewhere, setup must be given that workspace's `wrkspc_...` ID. Any auto-created tunnel, meaning one made because `TUNNEL_ID` was left unset, lands in the workspace setup uses. The ID is supplied through `ANTHROPIC_WORKSPACE_ID`.